**Letting staff check the AI use policy by asking Claude**

A verified nonprofit that wants staff to type "can I use Claude for this?" and hear back from its written AI use policy should first confirm that Skills and Cowork are both enabled for its Claude organization, on Team or Enterprise. Cowork means giving Claude an entire task, which it then carries out across the person's files and connected tools. Both are needed because the answer comes from the AI use policy lookup skill, part of the Claude for Nonprofits plugin, and that plugin requires them.